**Our team uses Claude Code, and our account is on Claude Platform on AWS. I've been clicking around for a Claude Code usage screen and can't find one. Did we miss a setup step?**

You didn't miss anything. Claude Platform on AWS has no dedicated screen for Claude Code usage, which is reported in the general usage view, so look for it there.

Two related capabilities are currently unavailable on Claude Platform on AWS. One is the Claude Code workspace that comes with automatic rate limits, and the other is the Claude Code Analytics API. Any reporting you planned to build on that API needs a different approach for an organization on Claude Platform on AWS.